Six phrases are listed as triggers for refreshing a financial model: "update model", "plug earnings", "refresh estimates", "update numbers for [company]", "new guidance" and "revise estimates". They suit the moments after a company reports earnings, after it updates guidance, or when an analyst's assumptions need refreshing. The skill that lists these phrases and is meant for those moments is model-update, which Anthropic publishes in its GitHub repository anthropics/financial-services.